**`GetMeetingClosedCaptionController()` in the Zoom Meeting SDK for Windows**

`GetMeetingClosedCaptionController()` is the `IMeetingService` method that returns an `IClosedCaptionController*`, the interface that handles closed captions and live transcription. The Windows captions example in the Zoom plugin (`partner-built/zoom-plugin` in the GitHub repository anthropics/knowledge-work-plugins) calls it first in `initializeCaptions()`. It stores the pointer in a global variable and tests it for null. When the pointer is missing, the function prints an error and returns, so initialization goes no further.

```cpp
IClosedCaptionController* g_captionController = nullptr;

// inside initializeCaptions(IMeetingService* meetingService)
g_captionController = meetingService->GetMeetingClosedCaptionController();
if (!g_captionController) {
    std::cerr << "Failed to get caption controller" << std::endl;
    return;
}
```